# Worked Example: A Layered Scene with the Zoom Apps SDK

Suppose a Zoom app needs to draw an image, a participant and a web view, each at its own position. The Layers APIs of the Zoom Apps SDK (`@zoom/appssdk`), listed in the Zoom plugin's API reference, cover each piece. The example assumes `zoomSdk.config(options)` has already been called.

The app begins by gathering context. `getRunningContext()` returns `{ context }`, with values that include `'inMeeting'`, `'inMainClient'`, `'inWebinar'` and `'inImmersive'`. `getMeetingParticipants()` supplies the people, each with `participantId`, `participantUUID`, `screenName` and `role`. For a topic line, `getMeetingContext()` returns `meetingTopic` along with `meetingID` and `meetingStatus`.

```javascript
const { context } = await zoomSdk.getRunningContext();
const { participants } = await zoomSdk.getMeetingParticipants();
```

Next it runs a rendering context, whose `view` is either `'immersive'` or `'camera'`.

```javascript
await zoomSdk.runRenderingContext({ view: 'immersive' }); // or 'camera'
```

All three drawing methods share `x`, `y`, `width`, `height` and `zIndex`. They differ in the field that identifies the content: `imageData`, `participantUUID` or `webviewId`.

```javascript
await zoomSdk.drawImage({ imageData: canvas.toDataURL(), x: 0, y: 0, width: 1280, height: 720, zIndex: 0 });
await zoomSdk.drawParticipant({ participantUUID: 'uuid', x: 0, y: 0, width: 640, height: 480, zIndex: 1 });
await zoomSdk.drawWebView({ webviewId: 'my-view', x: 0, y: 0, width: 400, height: 300, zIndex: 2 });
```

To finish, the app clears what it drew and closes the context. An image is cleared by `imageId`, not by `imageData`, and `closeRenderingContext()` takes no arguments.

```javascript
await zoomSdk.clearParticipant({ participantUUID: 'uuid' });
await zoomSdk.clearImage({ imageId: 'id' });
await zoomSdk.closeRenderingContext();
```